**Q: I assumed the first agent failure kills a Claude Managed Agents workflow run. I saw a failure, yet the run carried on. Bug?**

That's expected in this beta feature. When an agent in a run fails, the server usually gives it one more try on a new thread, and the other agents keep working meanwhile. If the second attempt also fails, the workflow program (the code the session's agent wrote to coordinate the run) can either handle the failure or let it end the run.

One caution applies. A run whose program handled a failure can still end as `completed`, so instruct the agent that the session runs to report what failed.